A venture analyst is screening young European software companies and wants to know how quickly one cloud cost vendor has gained customers, and what kind of organizations are buying.

For Pelanor, a small company whose FinOps (cloud cost management) platform is built on Claude, Anthropic's case study gives the numbers. Pelanor grew its customer base 10x in six months, from 5 customers to 50. Those customers spanned enterprises, government agencies and public companies. The case study attributes the growth to a shift from static dashboards to intelligent analysis, in which users ask Claude about their cloud spending in conversation. For her notes, the analyst should record that the 10x figure counts customers, that it starts from a base of 5, and that it is the case study's claim.